**Green check on our dry-run job, then the real apply refused after merge. Bug in `ant`?**

That's expected behavior. `ant apply --dry-run` exits 0 whether the plan is applicable or blocked, so a passing job says nothing about whether the later apply will succeed. A plan is blocked when, for example, someone edited an agent in the Claude Console, outside the files that `ant apply` syncs to the Claude API.

The dry run exists to inform people. It prints the plan, changes no resources, and leaves the lockfile `claude-lock.json` unwritten. To catch a blocked plan before merging, a reviewer has to read the output, where the plan ends with `This plan cannot be applied:` followed by the reason.